Batch data and Sealed Safety Data are two exceptions to keeping Enterprise Frontier Safeguards (EFS) workspace data in a company's own bucket on Claude Platform. Anthropic stores the prompts and responses of batches outside that bucket, unless the organization has Legacy Zero Data Retention (ZDR), in which case the workspace refuses new batches. Sealed Safety Data might go to Anthropic-managed storage during the period before the bucket change takes effect.